**Finding the right setting for a Zoom co-browsing feature**

To add annotation tools to a Zoom co-browsing session, a developer looks at `allowAgentAnnotation` and `allowCustomerAnnotation`. Hiding sensitive data from agents leads to `piiMask`, and letting agents control the customer's page leads to `remoteAssist`. A fifth option is `multiTabSessionPersistence`. Together these are the Zoom Cobrowse SDK initialization settings listed by the `zoom-cobrowse-sdk` skill, a reference skill in the partner-built Zoom plugin hosted in anthropics/knowledge-work-plugins on GitHub.